Setting up the Linear bridge without Claude's guidance begins with authentication, using `ant auth login` or `export ANTHROPIC_API_KEY`. Next, `ant apply agents environments` creates the agent and environment. The developer then runs `cp .env.example .env`, works through the local dev checklist in `skill.md` covering the Linear half and the webhook half, and finishes with `bun run dev`. That sequence is the by-hand route in the Linear × Claude Managed Agents quickstart from anthropics/claude-quickstarts.